A veterinary clinic's booking site runs on Ruby, and pet owners describe their problem in a free-text box. The developer asks Claude for JSON and then copies hash keys into an object by hand, which breaks when a key is missing.

Structured outputs replace that glue code: Claude's response follows a schema. In the Claude Ruby SDK, the schema is a class that extends `Anthropic::BaseModel`, passed to `client.messages.create` as `output_config: { format: VisitRequest }`.

```ruby
client = Anthropic::Client.new

class VisitRequest < Anthropic::BaseModel
  required :pet_name, String
  required :symptom, String
  required :urgent, Anthropic::Boolean
end

message = client.messages.create(
  model: Anthropic::Model::CLAUDE_OPUS_5_6,
  max_tokens: 1024,
  messages: [{
    role: "user",
    content: "Extract the visit details: Biscuit has been limping since Monday, please see him today."
  }],
  output_config: { format: VisitRequest }
)

visit = message.parsed_output
puts visit
```

The SDK derives a JSON schema from the class and transforms it. The parsed result lands in `parsed_output` as a typed Ruby object. True-or-false fields are declared with `Anthropic::Boolean`.